Monitoring that reads only the Admin API's latest check result (`healthy`) and check time (`last_checked_at`) can miss a broken Amazon S3 bucket in the Enterprise Frontier Safeguards beta, because those values stay as they were when a day's check reaches no result. To catch a failure in customer-owned storage, send requests and see whether new objects arrive under `slab/` or `safeguards-data/slab/`.